Turning an issue into an opened pull request, and recovering if CI or a reviewer objects, is the starting job of one Claude Managed Agents pattern. From there a founder can add a grounding pass on an unfamiliar repository before work begins (the `explore_unfamiliar_codebase` tutorial), start runs from their issue tracker, and connect GitHub MCP together with a credentials vault. The launch-your-agent skill from Anthropic files this under "Engineering agent: issue → PR" in its examples bank, citing the `CMA_orchestrate_issue_to_pr` and `fix_failing_tests` cookbooks.